A property manager routes tenants' repair requests through the Claude API and is unsure whether faster routing is worth paying more for. Her developer has a shortlist of quick setups, each stacking several changes, and cannot say which change did the work.

A measured latency search on the Claude API, which weighs many changes on an eval, answers both questions near its end. It chooses two results: the best at no more than today's cost, and the best within the cost limit per task. The manager can then see what is available at her current spend next to what the limit buys. A cost within the measured noise of either threshold counts as within it. Next, each kept change is removed once, which gives that change's share. Both results are afterwards re-run in a fresh pass, and those numbers are the ones reported.